Success of a request does not mean that every value in the input reached the JSON. Claude Fable 5.2 could return the following for a schema listing `notes`, `name`, `email` and `age` in that order, with `"required": ["name", "email"]` and `"additionalProperties": false`:

```json
{
  "name": "John Smith",
  "email": "john@example.com",
  "age": 35
}
```

Because the object starts at `name`, the earlier slot for the optional `notes` has already passed and cannot be filled afterward. The cause is property ordering in structured outputs on Claude 5.5 and earlier models, Claude Mythos Preview among them.